A museum's sysadmin maintains a pinned, older copy of the `ant` CLI, and it offers no way to log a curator out of Claude on all devices. A hand-written HTTP request to the same endpoint returns 400.

The Claude Admin API's sign-out endpoint, `POST /v1/organizations/users/{user_id}/sign_out`, is in beta for Claude Enterprise organizations, and every request must carry this header:

```
anthropic-beta: admin-user-sign-out-2026-10-08
```

Without it, the response is a 400 whose message names the value. The SDK and the `ant` CLI add the header automatically. When an installed version lacks the endpoint, the fallback is plain HTTP with the header set by hand, alongside the `anthropic-version` header that every request needs and an Enterprise Admin API key holding `write:members`.